The installation settings endpoints of the Plugins API read, set, and remove the rules for who can use an organization-owned plugin in Claude Enterprise:

```
GET /v1/organizations/plugins/{plugin_id}/installation_settings
POST /v1/organizations/plugins/{plugin_id}/installation_settings/{target}
DELETE /v1/organizations/plugins/{plugin_id}/installation_settings/{target}
```

They work normally when the organization's customer-managed encryption key is unavailable. In that same period, plugin creates, version creates, archive downloads, and served-version changes return `400` with `cmek_key_disabled` or `cmek_key_network_blocked`.